**Background PR monitoring in Claude Code on desktop**

Claude Code on desktop keeps watching a GitHub pull request (PR) after the user has moved on to other work. A user can finish one task in a session, open a PR for it, and begin a new task. Meanwhile Claude Code monitors the first PR in the background and attempts to fix failures in CI (continuous integration) checks. The aim, as Anthropic described it on February 20, 2026, is a PR that is ready to merge, or already merged automatically, when the user switches back to that task.